Each Anthropic SDK for Claude Platform has its own install step. Python (PyPI), TypeScript (npm), C# (NuGet), Go, PHP (Packagist) and Ruby (RubyGems) use these commands, in that order:

```bash
pip install anthropic
npm install @anthropic-ai/sdk
dotnet add package Anthropic
go get github.com/anthropics/anthropic-sdk-go/v2
composer require "anthropic-ai/sdk" "guzzlehttp/guzzle:^7"
bundle add anthropic
```

The Java SDK comes from Maven Central and is declared as a build dependency instead:

```kotlin
implementation("com.anthropic:anthropic-java:3.27.0")
```